`GET /inclusion`, the Compliance API endpoint that proves one event is in the Access Transparency transparency log (beta), depends on a published checkpoint. A checkpoint is the log's signed commitment to its entries, and a proof exists only after one covers the event's position. For a newly served event that normally happens very shortly after the event appears. Asking before then returns `404`, and the right response is to wait a short time and send the request again.